Formulas, colored cells and formatting that were requested from Claude may seem absent at first glance. They live in the actual spreadsheet file, which has to be downloaded and opened to view the full result or to keep editing it. What appears in the Claude conversation is the chat preview, and that preview displays just the basic structure of the spreadsheet.